Reading earlier output in Claude Code's fullscreen rendering is easier when the view stops jumping to the newest lines. To stay at your scroll position while Claude keeps working, set `"autoScrollEnabled": false`; you will still see permission prompts beneath the transcript. The Boolean defaults to `true`, which tracks new output to the end of the conversation. Any settings file can hold it. The **Auto-scroll** row in `/config`, shown when fullscreen rendering is on, is another route, and it stores the value in user settings.